**Q: Two agents in our stack: one batch-processes hundreds of reports in a workflow run, the other is a support bot. Which one benefits from reviewer agents?**

The batch agent. In a Claude Managed Agents (beta) dynamic workflow run, reading items in parallel and combining the results gives speed and coverage. What raises quality is a review of every item, at roughly one more agent per item.

That advice is about a run's items and doesn't carry over to the support bot. An agent answering one question at a time works out each answer itself, with no extra checkers, voters or second model passes, since each pass multiplies the cost of every answer. For its accuracy, supply the documents and tools it needs, tell it to check its own work before replying, and raise its effort. If a user explicitly asks for a checker, build it.